An admin may add a GitHub repository in Claude Tag and still find that Claude can't reach it from a certain Slack channel. One cause is that the repository was placed in a bundle, a shared set of repositories, whose places don't include that channel. Being in a bundle isn't enough: the bundle must apply to the channel, which is set under **Where it applies** on the bundle's page.